**Laying out table-like content on a PDF page**

An invoice grid of items, quantities, prices and totals is built from nested loops in the pdf skill reference of the claude-agent-sdk-demos research agent from Anthropic. Each cell moves x right by 120, and each row moves y down by 25, starting from the page height minus 150. The title and header background above it are also positioned by subtracting from `height`, the latter drawn with `page.drawRectangle`.

```javascript
const items = [
    ['Item', 'Qty', 'Price', 'Total'],
    ['Widget', '2', '$50', '$100'],
    ['Gadget', '1', '$75', '$75']
];

let yPos = height - 150;
items.forEach(row => {
    let xPos = 50;
    row.forEach(cell => {
        page.drawText(cell, {
            x: xPos,
            y: yPos,
            size: 12,
            font: helveticaFont
        });
        xPos += 120;
    });
    yPos -= 25;
});
```

Here `helveticaFont` is the embedded `StandardFonts.Helvetica`, and each cell is written by pdf-lib's `page.drawText`.